**Q: Can I send two video subscription requests in Zoom RTMS and get two participants' cameras at once?**

No. Only one participant stream can be active at a time, and the newest successful subscription replaces the previous selection, so a successful second request switches you to the second person. That constraint comes from the RTMS lifecycle guide in the partner-built Zoom plugin in anthropics/knowledge-work-plugins. To pick a participant, send `msg_type: 28`, called VIDEO_SUBSCRIPTION_REQ, on the signaling WebSocket with the `user_id`, `subscribe: true` and a `timestamp`.

```javascript
signalingWs.send(JSON.stringify({
  msg_type: 28, // VIDEO_SUBSCRIPTION_REQ
  user_id: userId,
  subscribe: true,
  timestamp: Date.now()
}));
```